**Q: I assume `/analyze-bond-basis` in the LSEG plugin pulls an actual repo quote from a dedicated repo tool to judge the implied repo rate. True?**

A: No, it uses a proxy. The `/analyze-bond-basis` command in the LSEG Financial Analytics Plugin tells Claude to call `interest_rate_curve` for the future's currency, first to list and then to calculate. The short-end rate from that curve serves as the repo proxy. Claude then computes the implied repo rate and compares it with market repo. This is the fourth of the command's seven steps. The comparison of implied repo vs market repo goes into the report's basis calculation table, and the command also has Claude lead the report with it, alongside the basis trade assessment.